An engineer at a museum wants a Linux server with no microphone or camera to play a narrated tour, with its own audio and pictures, into a Zoom Video SDK session. The Video SDK for Linux architecture guide in the partner-built Zoom plugin (anthropics/knowledge-work-plugins) answers with virtual devices, which are interfaces the application implements to handle custom media. There are four:

- `IZoomVideoSDKVirtualAudioMic` sends custom audio.
- `IZoomVideoSDKVirtualAudioSpeaker` receives audio, for headless setups.
- `IZoomVideoSDKVideoSource` sends custom video.
- `IZoomVideoSDKShareSource` sends custom share.

Timing matters: the devices must be set before joining the session. For the narration and pictures, the engineer assigns her implementations to the session context and only then joins.

```cpp
session_context.virtualAudioMic = new VirtualMic();
session_context.audioOption.connect = true;
session_context.audioOption.mute = false;
session_context.externalVideoSource = new VirtualVideo();
video_sdk_obj->joinSession(session_context);
```